Operations coordinator Ibrahim fields two kinds of chores in Slack. Coworkers ask him where the travel policy lives, and he hunts through folders for the link. He also reads vendor proposals line by line against a printed list of requirements.

Claude Tag, Claude in Slack, handles both once an admin has linked Google Drive, Notion or Confluence to the channel as a connection. For the first chore, anyone can mention `@Claude` to look up policies, runbooks or prior decisions, and Claude replies with the source it drew on. For the second, Claude checks documents in the connected tool against a checklist or policy and posts findings for each item, which suits ops, compliance or anyone reviewing against criteria. Ibrahim can post `@Claude what can you access from this channel?` to confirm that one of those three tools is connected.